"What's actually in the orders table?" Marco, who runs operations for a furniture retailer, needs to know which fields it has, what kind of value each holds, and which ones may be left blank before he asks anyone to build a report on it. The company's database is PostgreSQL.

Anthropic's Data Analyst plugin has a skill, `/explore-data`, whose pattern for column details in PostgreSQL answers this when a data warehouse is connected:

```sql
SELECT column_name, data_type, is_nullable, column_default
FROM information_schema.columns
WHERE table_name = 'my_table'
ORDER BY ordinal_position;
```

Here `'my_table'` is a placeholder, so Marco's version uses the real name of his table instead. Each row of the result describes one column: its name, its data type, whether it can be null, and its default value. The rows are sorted by `ordinal_position`.